**I assumed each Slack channel holds its whole Claude Tag configuration. So why does one channel follow instructions nobody set there?**

A channel doesn't have to hold all of its own configuration. With Claude Tag, a setting can originate at three levels: the channel itself, the Slack workspace that contains it, or your Slack defaults, which are the organization-wide values configured in claude.ai. The instructions you noticed may be inherited from the workspace or from those defaults.

The Claude Tag API (beta, Claude Enterprise organizations only) merges the three levels for you and labels the origin of every value. For example, one response can show that the Slack defaults supply the instructions, the workspace turns Claude off, and the channel picks the model. Admins use that view to confirm Claude follows their policy.